Tokens served from the Claude prompt cache as hits are not deducted against your rate limit. That matters to a team whose jobs resend a large shared prefix at intervals of ten or twenty minutes, since the default 5-minute lifetime is shorter than those intervals. Keeping the prefix cached for longer lets those Claude API requests be hits, which improves rate limit utilization. The extra-cost feature that does this is the 1-hour cache, set with `"ttl": "1h"` inside `cache_control`.